Claude Sonnet 5.6 is supported for compaction and preserved thinking almost everywhere the beta is offered. With that feature, thinking blocks in turns kept after the API's compaction summary can remain valid on later Messages API requests. Coverage for the model includes the Claude API, Claude Models on Google Cloud (Google managed), Claude Platform on AWS, and Microsoft Foundry whether hosted on Anthropic or on Azure. Amazon Bedrock is the lone exception and does not list Claude Sonnet 5.6.